**Server-managed settings at startup in Claude Code 2.1.359**

Server-managed settings gained two startup rules in Claude Code 2.1.359, released January 5, 2027. The first request began waiting up to 30 seconds for server-managed settings that set `ANTHROPIC_BASE_URL`, `ANTHROPIC_API_KEY`, `ANTHROPIC_AUTH_TOKEN` or a cloud provider. Sessions also began stopping with an error until the settings load, in cases where those settings set `ANTHROPIC_BASE_URL`, a cloud provider or an API key.